The Claude Academy course "Claude with Amazon Bedrock" includes a RAG (retrieval-augmented generation) example in which semantic search, which finds related content through embeddings, is run for the incident ID "INC-2023-Q4-011". The desired results were the document's Cybersecurity and Software Engineering sections. Semantic search instead returned Cybersecurity and Financial Analysis, so one wanted section was found, one was missing, and an unrelated one took its place.